**Task-tracking tools missing on a model in Claude Code**

Not every model receives task-tracking tools by default in Claude Code; only some do. From v2.1.233, the environment variable `CLAUDE_CODE_ENABLE_TODO_TOOLS=1` extends them to all models. That variable governs whether the tools are available, while `CLAUDE_CODE_ENABLE_TASKS` continues to decide whether they are the Task tools or `TodoWrite`. The following combination gives the legacy `TodoWrite` tool on any model:

```bash
export CLAUDE_CODE_ENABLE_TODO_TOOLS=1
export CLAUDE_CODE_ENABLE_TASKS=0
claude
```